**The same two odd cases have failed since round one of my eval hill-climb, and the analysis never even mentions them. Bug?**

That's how the analyzer works. In hill-climbing a Claude-powered app against a fixed eval, each round's analysis picks the single behavior that most often costs the grade. It goes worst bucket first, so a tail of many small failure buckets, each costing one or two cases, never gets a turn. The way to see that long tail is a categorization round: a fresh analyzer subagent sorts every remaining train-split failure by root cause. The cue to run it is two or three consecutive rounds in which the test score hasn't cleared the noise band despite changes that should have helped.